**Finance wants to review our Claude subscription. Which console do I send them to?**

*We previously used the Claude API directly through an Anthropic organization. We've since moved to Claude Models on Google Cloud (Anthropic managed), and I assumed billing would live where it always did.*

Point them to Google Cloud Marketplace at https://console.cloud.google.com/marketplace. The subscription and billing for Claude Models on Google Cloud (Anthropic managed) are managed there, the same place where you found the listing and clicked **Subscribe** during setup. Google Cloud handles billing for this offering even though Anthropic runs the API. Your earlier Anthropic organization is independent of the new one and keeps its current billing, so finance should treat the two separately. Billing questions about the Google Cloud subscription go to Google Cloud Support.